pip, uv and Poetry are the Python package managers that a Claude Managed Agents (beta) cloud sandbox contains from the start. The sandbox, an isolated Linux container on Anthropic-managed infrastructure, equips other languages as well. Node.js has four managers: npm, Yarn, pnpm and Bun. Ruby has Bundler and RubyGems, and PHP 8.3 has Composer. These apply to `cloud` environments; a self-hosted sandbox has whatever the developer's worker provides.